For two weeks, a consultant building a knowledge assistant for a furniture maker has compared ways of splitting documents, hoping to pick the perfect one before writing any code. The assistant will use Claude on Vertex AI with RAG (Retrieval Augmented Generation), which retrieves document pieces called chunks and inserts them into prompts.

Choosing a chunking strategy is often an iterative process, so the reading can give way to trials. He should start with a simple approach, such as equal-sized character chunks with some overlap. Next, he tests it on the client's specific documents and use cases, for example by asking the questions that workshop staff really ask and checking what is retrieved. Then he refines the approach based on the results. The best chunking strategy is the one that works reliably for the particular data and requirements, which in his case means this client's assembly guides and catalogues.